**Where do `project_id` and `region` go in the Python client for Claude Models on Google Cloud (Anthropic managed)? Our constructor has always taken them.**

The new client is created with no arguments. Code for the Google managed offering looks like this with the global endpoint:

```python
from anthropic import AnthropicVertex

project_id = "MY_PROJECT_ID"
region = "global"

client = AnthropicVertex(project_id=project_id, region=region)
```

For Claude Models on Google Cloud (Anthropic managed), it becomes:

```python
from anthropic import AnthropicGoogleCloud

client = AnthropicGoogleCloud()
```

`AnthropicGoogleCloud` reads your project ID and workspace ID from environment variables, so set those first. Messages API calls stay as they are, with two exceptions to review: model IDs, and any features the Anthropic managed offering doesn't support.